# Worked example: verifying deploys with a Claude Code cloud scheduled task

Priya wants smoke checks after each production deploy and again every night. She uses a cloud scheduled task, a saved Claude Code configuration that was formerly called a routine and is in research preview.

**Triggers.** In the **Trigger** row of the **New scheduled task** dialog she selects **API**, so her deploy pipeline can start the task with an HTTP POST and a bearer token. She clicks **+** at the end of the row and adds **Schedule** with a preset frequency. The third choice, **GitHub event**, takes a repository, an event, and optional filters, and she does not need it here.

**Repository and environment.** After selecting the service's repository, she finds no **Cloud environment** field below **Trigger**, so she opens **Advanced settings > General** and picks one there. That environment sets the network access level for each run and the variables available to Claude. Its setup script installs her smoke-check tools, and caching of the result spares later sessions from repeating the script.

**Token.** Clicking **Create** brings up the **API token** dialog. She copies the token before closing it, because the value is shown only once.

**First run.** The task's detail page opens. From now on the task runs whenever either trigger matches, but Priya wants a result today, so she clicks **Run now**.

**Inspection.** The run appears in the **History** list on the detail page. Clicking it opens the full session, where she reads what Claude did, reviews its changes, and has the option to create a pull request. Tonight's scheduled run will get a new session of its own.